An ordinary developer account is enough to run Claude Code in the terminal without the organization's settings; administrator rights aren't needed. An administrator planning a rollout therefore has three kinds of limits to consider: keys placed in each computer's managed settings, keys placed in the organization's console JSON, and controls outside Claude Code. Each known bypass is limited by one of these, and a few, like `claude mcp serve`, are limited only by the outside controls. The settings in question are those of the Enterprise Admin Console.